A student teacher feels ready for small-group work but is unsure how to lead the parts of a science lesson where everyone is together. She wants to know what to ask and what to avoid. Her school uses OpenSciEd.

The science teacher plan described in Anthropic's `k12-lesson-differentiation` skill is organized by lesson phase, and each whole-class phase gets its own section headed "[Phase Name — whole class]". That section lists teacher facilitation moves, key questions, and what not to do.

Two more items appear when OpenSciEd use is confirmed: a consensus model update move and a reference to the Driving Question Board (DQB). Confirmation comes from the teacher saying so explicitly or from OpenSciEd structural markers in the uploaded lesson. If she tells Claude "we use OpenSciEd", her whole-class phases are to include both additions.